A food delivery startup is moving to a new observability vendor. Its setup script needs to repoint where Claude Platform sends telemetry, but the Admin API key that the script uses can only look at the configuration and test it.

This limit began on December 9, 2026. API keys from the Claude Console, Admin API keys included, can only view and test telemetry destinations. Adding, changing, disabling, or deleting a destination takes one of three routes:

- Use the Claude Console.
- Sign in to the `ant` CLI as an admin.
- Use a service account's `org:admin` token.

For an unattended script, the service account token is a natural choice. With either a sign-in or a token, leave `ANTHROPIC_API_KEY` unset:

```bash
unset ANTHROPIC_API_KEY
```

A monitoring job that only views or tests destinations can keep its API key.